A hotel group runs a separate Claude Enterprise organization for each brand, and a developer is writing a report of which brands had their security settings read last week. He planned to match timestamps against his job scheduler's logs to guess the target of each read.

Guessing is unnecessary. Requests to the Compliance API Security posture endpoint record a `compliance_api_accessed` activity, and that activity's `url` field names the organization that was read. The endpoint's path has the form `/v1/compliance/organizations/{organization_id}/security_posture`, where `organization_id` is the `uuid` of a linked organization, so his report can take the organization from `url` and map it to a brand.

The activity is recorded for parent-organization keys and for single-organization keys on Claude Enterprise, once the request passes key, scope and version checks without a query parameter. Failed requests can appear too, so an entry does not prove a successful read.